`init.plugin_errors` in the Claude Agent SDK for TypeScript grew wider in version 0.3.323: it began to also list load errors of plugins that managed settings enable. The release warned about timing, because a check on this list can trip before the background install ends. An environment variable makes it wait for the install:

```bash
CLAUDE_CODE_SYNC_PLUGIN_INSTALL=1
```